**Billing errors and external key webhooks in Go**

Go applications that handle billing-related failures from anthropic-sdk-go gained several error codes on 2026-11-17: `contract_spend_limit_reached` on messages, `user_profile_billing_not_authorized`, and a set of codes for linked billing refusals. Webhook events that report the failure and the recovery of an external key came on the same day, as did support, in beta, for a request parameter named `billing_policy`. The Anthropic Go SDK release that carried these changes was 2.11.0.